Claude Data is the Claude feature that turns questions about a company's data into finished work: dashboards, data stories, narrated short videos, and letters. A user connects a data warehouse or another app, asks a question in plain language, and Claude writes the queries and builds the result. It is available on Pro, Max, Ultra, Team, and Enterprise plans.